Someone at a car-wash franchise forwards the ID of one odd run from the shift-rota agent and asks the developer to look at it and then retire it. The developer's habit is to add a temporary route to the app for chores like this.

With Claude Managed Agents, ops and inspection calls of this kind are typically made from a terminal, not from application code. The `ant` CLI targets a single session, one running instance of an agent, through the `--session-id` flag:

```sh
ant beta:sessions retrieve --session-id "$SID"
ant beta:sessions archive --session-id "$SID"
ant beta:sessions delete --session-id "$SID"
```

Here `$SID` is a shell variable holding the session's ID. `retrieve` fetches the session for inspection. `archive` makes it read-only, and that step cannot be reversed. `delete` removes it permanently, with its event history, container and checkpoints. The developer retrieves first and then picks one of the other two.